The TeamCity CLI plugin is an entry in the Claude plugin marketplace on claude.com. Its listing describes it as an agent skill, and its subject is TeamCity CI/CD (continuous integration and continuous delivery). The skill interacts with TeamCity through a command-line interface (CLI) whose command is `teamcity`, and the plugin takes its name from that tool.